A solar installer has two programs that call Claude: a quote writer in a Kubernetes cluster on Azure and a permit-checklist job on a plain virtual machine. The developer wonders whether they can sign in the same way.

Both can use Workload Identity Federation with Microsoft Entra ID, but they get their Entra token by different routes. The quote writer, on Azure Kubernetes Service (AKS), uses Entra Workload Identity. The job on the VM uses a managed identity and requests its JSON Web Token from the platform's local token endpoint. VM Scale Sets, App Service, Functions and Container Apps take the managed identity route too.

How the token is obtained is the only difference. On both paths, the token presented to Anthropic for Claude API access carries the tenant-specific Entra issuer, with the managed identity's object ID in the `sub` and `oid` claims.